**My Claude Managed Agents script reuses one header block everywhere, with the JSON content type and the beta header. Should I use it for uploading a file with cURL too?**

Leave that block out of the upload. A file upload to Claude Platform goes to `POST https://api.anthropic.com/v1/files` and sends the file as a form field named `file`, using cURL's `-F` option instead of a JSON body. The documented request carries just two headers, `x-api-key` and `anthropic-version: 2026-10-21`. It omits both `Content-Type: application/json` and the `anthropic-beta` header that session and agent calls send.

```bash
curl -X POST https://api.anthropic.com/v1/files \
  -H "x-api-key: $ANTHROPIC_API_KEY" \
  -H "anthropic-version: 2026-10-21" \
  -F "file=@path/to/file.txt"
```

Change `path/to/file.txt` to the location of your file.